A control group with 11 mice although the paper claimed 12 per group; baseline and final corticosterone values from the same animals analyzed with an unpaired t-test; a Day 5 latency reported as p=0.02 when the data gave p=0.026; a methods description that did not fit the paired samples. All of these surfaced when a sleep deprivation manuscript was compared with its experimental data. They are among Claude's findings in Claude Academy's example of verifying statistics in Claude.ai.